**Q: My coworker's MCP Inspector TUI has tabs like Network and Tasks that mine doesn't show. I thought the tab bar was fixed, so is my install broken?**

Missing tabs don't mean a broken install, because the tab bar in the MCP Inspector's terminal interface depends on the server. Two rules decide what appears.

Auth, Network, and Console show up only for the transports they apply to. Auth and Network concern HTTP or SSE servers, while Console concerns stdio servers.

Subscriptions, Skills, Tasks, and Events show up only once a connected server supports them: resource subscriptions, the skills extension, Tasks, and the Events extension, respectively. Events also requires a modern-era connection, set with `protocolEra: "modern"` on the server's entry.